Lucas archives the findings that Claude Code's helper agents produce during code review. Since he began working in auto mode, his archive has filled with brief notes where full reports used to be.

He was reading `content` from the `Agent` tool's `completed` result. On Claude Code v2.1.271 or later, a subagent that runs with the `SubagentHandback` tool, which Claude Code provides in auto mode, delivers its report through that tool instead of returning it as text. The `content` field then carries only a short note about the hand-back.

To get the report, Lucas matches a hook on `SubagentHandback`, using either `PreToolUse` (before the tool call) or `PostToolUse` (after it), and reads `tool_input.message`. A command hook receives that JSON on stdin.

```python
import json, sys

report = json.load(sys.stdin)["tool_input"]["message"]
```